Workers, in Claude Platform's orchestrator-and-workers pattern, are the lower-cost models in the setup. They receive bulk work from an orchestrator, which is the model that delegates it. Because the high-volume portion of the job lands on these cheaper models, the pattern serves the general goal of a multimodel strategy: pair a lower-cost model with a frontier model and have most tokens charged at the lower rate. It is one of two common multimodel patterns, the other being an executor that escalates hard decisions to an advisor.